Weakening sandbox isolation, injecting credentials, terminating sandbox TLS, and routing sandbox traffic through the user's own proxy are all effects that must be approved before they take hold when they come from server-managed settings. Claude Code 2.1.251 introduced that requirement. It also narrowed what the user has to review, limiting the list to settings changed since the last approval in the managed settings approval dialog.